**The people side of the Claude Admin API: organization info, members and invites**

The Admin API is the part of Claude Platform that administers an Anthropic organization. It sends no messages to a model. Its endpoints sit under `https://api.anthropic.com/v1/organizations/*`. SDK releases from August 26, 2026 on expose them under `client.beta.organization`, and the `ant` CLI exposes them under `ant beta:organization`.

The simplest call describes the organization itself. `GET /v1/organizations/me` returns organization info, and the Python SDK wraps it as a method directly on the accessor, with no sub-resource in between:

```python
org = client.beta.organization.retrieve()
```

On the command line the same request is `ant beta:organization retrieve`.

Members live at a path whose name differs from the concept: `/v1/organizations/users`. The Python accessor follows the path, so it is `client.beta.organization.users`, with `list`, `update` and `remove`. The CLI forms are `ant beta:organization:users list`, `update` and `remove`.

```python
for member in client.beta.organization.users.list(limit=10):
    print(member)
```

In Python, `limit` sets the page size, and the iterator fetches further pages on its own.

Invites are a separate resource at `/v1/organizations/invites`. The accessor `client.beta.organization.invites` offers `create`, `list` and `delete`, mirrored by `ant beta:organization:invites create|list|delete`. The verbs differ between these two resources: an invite is deleted, while a member is removed.

A third, narrower kind of membership applies to one workspace. It is managed at `/v1/organizations/workspaces/{id}/members` through `client.beta.organization.workspaces.members`, whose methods are `add`, `list`, `update` and `remove`. The CLI nests it the same way: `ant beta:organization:workspaces:members add|list|update|remove`.